`DELETE /v1/organizations/users/{user_id}` removes a member from a Claude Enterprise organization through the Admin API. If the person occupied a purchased seat, that seat goes back to the organization's pool. The call requires the `write:members` scope. In the Python SDK:

```python
client = anthropic.Anthropic()

removed_user = client.organization.users.remove("user_01AbCdEfGhIjKlMnOpQrSt")

print(f"id: {removed_user.id}")
```

The response has the type `user_deleted` and names the removed member:

```json
{
  "type": "user_deleted",
  "id": "user_01AbCdEfGhIjKlMnOpQrSt"
}
```